**Which mid-run edits can trigger a 400 on a Claude model with preserved thinking?**

Three of them can: changing the system prompt, changing the tools, or changing an earlier message. On models with preserved thinking, any of these edits invalidates the thinking blocks that follow it, and the next request from the beta tool runner in Anthropic's SDKs can be rejected with a 400.

Leaving thinking out of your request is no protection, because the error can occur even when you didn't ask for thinking. Keep already-sent content as it is. On models that support mid-conversation system messages and tool changes, append a system message for new instructions and use the runner's add and remove helpers for tools. Those helpers need the `inline-tools-2026-09-15` beta on a platform that accepts it.